The `reason` field tells a Claude Code `Interrupt` hook (Claude Code v2.1.335 or later) why Claude's turn was cut off. `stop` means `Esc`, `Ctrl+C`, or a stop request arrived while Claude was working. `permission_denied` means a denial ended the turn, which includes pressing `Esc` at a permission prompt. `rewind` appears when the user goes back to an earlier message or edits the prompt after Claude declines it. Every remaining cause is reported as `other`.